An AI system can be entered into an EU AI Act inventory before its role and tier have been decided. Only `name`, `owner`, `description`, `status` and `eu_nexus` must be supplied, either by answering questions one by one or by pasting them in, and the status is `planned`, `in_development`, `in_production` or `deprecated`. Classification can wait until the user runs `/ai-governance-legal:ai-inventory classify <id>`. This deferral is built into the Add flow of ai-inventory, a skill in the ai-governance-legal plugin of Anthropic's claude-for-legal repository.